# Reply to a developer: fallback credit for Claude Sonnet on Bedrock

You asked whether your hand-written refusal retries can redeem fallback credit on Bedrock, where you run Claude Sonnet 5.5 today and plan to add Claude Sonnet 5.6. Fallback credit is the Messages API beta that returns a token with a refusal and discounts the retry on another model.

The two versions are supported on different platforms. Claude Sonnet 5.5 is on the Amazon Bedrock list, together with Claude Fable 5.1, Claude Mythos 5.1, Claude Fable 5, Claude Opus 5.5, and Claude Opus 5. Claude Sonnet 5.6 is on the Amazon Bedrock (bedrock-runtime) list, whose only other entries are Claude Fable 5.2 and Claude Opus 5.6.

On both Bedrock platforms the token is bound to your caller identity, since they have no workspaces. Claude Models on Google Cloud (Google managed) follows the same rule, in case you deploy there later.

You also wanted to know where the widest coverage is. Ten models have the beta in total:

- Claude Sonnet 5.6 and 5.5
- Claude Opus 5.6, 5.5, and 5
- Claude Mythos 5.2 and 5.1
- Claude Fable 5.2, 5.1, and 5

All ten are available on the Claude API, on Microsoft Foundry (hosted on Anthropic), and on both the Anthropic managed and Google managed versions of Claude Models on Google Cloud.

Since you write the retry yourself, send `fallback-credit-2026-07-01` on the first request and on the retry, and put the refusal's `fallback_credit_token` on the retry within 5 minutes.